**Inherited a script full of `ant` calls. What else can these commands take?**

*A coworker left me a shell script that drives the Claude API through `ant`. One line runs `ant beta:sessions create`, and I can't tell what other options it has.*

The CLI describes itself at two levels. Run `ant --help` to get the local list of resources. After that, append `--help` to whichever subcommand interests you, and it shows the flags and parameters that subcommand accepts.

```bash
ant --help
ant beta:sessions create --help
```

Knowing the naming pattern makes the list easier to read: commands are `resource action`, nested resources are joined with colons, and beta resources such as sessions and agents carry the `beta:` prefix.